Switching an existing Claude Managed Agents agent to another model takes either a plain model string or, where more control over configuration is wanted, a `model_config` object. The string form looks like this:

```json
{"model": "claude-opus-5-5"}
```

An update can keep the model, by not mentioning it, or change it, but there is no way to clear it. Both forms go in the `model` body parameter of the beta Update Agent endpoint, `POST /v1/agents/{agent_id}`.